**Q: When the Code Modernization plugin re-verifies my migration, can it regenerate the old comparison data to start clean?**

No. In step 4 of `/code-modernization:modernize-verify`, the command that re-checks whether modernized code behaves like the legacy code, the development cases are off limits. Those cases are the inputs, the legacy outputs and `cases.json` left from development, and Claude is told never to touch them. The command also tells Claude to read any development generator or runner before running it. The reason is practical: some of those scripts delete their own inputs or outputs, so running one unread could destroy the very cases that must stay untouched.